On Monday, a tax-form explainer running Claude at a reduced thinking setting missed cases 4, 19 and 31 of its eval. On Tuesday, with nothing changed, it passed those and missed 8 and 22. The developer suspects a flaky harness.

In an eval-driven cost-reduction search, this is the anticipated result of lowering effort. Failures at reduced effort do not attach to fixed cases; they move between runs, since "shallower thinking fails wherever the margin is thin." A list of missed case numbers from one run describes that run only.

The decision method that fits is aggregate non-inferiority over multiple runs. The developer runs the full eval several times at the lower effort level and asks whether the overall result is no worse than the incumbent, the best configuration so far. Per-case reads, such as checking whether case 19 recovered, are never the basis for keeping or rejecting the cut.